**Catching up after a weekend offline**

A bookkeeper's nephew built her an agent that files incoming invoice emails. It was off all weekend, and he assumed the MCP server would remember where delivery had stopped.

With webhook delivery in the MCP Events extension (SEP-3415, created 2026-10-05, status Final), remembering is the client's job. The cursor, an opaque position marker, is owned by the client, and the server does not persist a cursor position per subscription across restarts.

The `cursor` in the `events/subscribe` request tells the server where to begin. Sending `null` means "start from now", which passes over the weekend's mail. A non-null value, such as `"cursor": "cursor_start_001"` saved from an earlier response, requests replay from that position. The server honors it when the event type is backed by a durable upstream. He should store cursors and check `truncated` in the response, which is true if delivery started later than requested.